If a pitch deck template wants a CAGR and only annual figures exist, the rate is calculated from the endpoints. A required range is built from the min and max of individual figures, a percentage is calculated as a share from absolute values, a summary category replaces a detailed breakdown, and a consensus comes from applying a methodology to multiple sources. These format transformations are listed in `slide-templates.md`, a reference file of the Pitch Agent plugin's pitch-deck skill in the anthropics/financial-services repository.